A developer is writing a science tutoring bot in Python and wants a quick script that prints how large a prompt is before it goes to `claude-opus-5-6`. The Anthropic Python SDK has a method for this: `client.messages.count_tokens`, which calls the Claude API's token counting endpoint. It is invoked on an `anthropic.Anthropic()` client with the model, an optional system prompt and the messages.

```python
import anthropic

client = anthropic.Anthropic()

response = client.messages.count_tokens(
    model="claude-opus-5-6",
    system="You are a scientist",
    messages=[{"role": "user", "content": "Hello, Claude"}],
)

print(response.json())
```

Calling `response.json()` here gives `{ "input_tokens": 14 }`, the total number of input tokens for the request. To measure the tutoring bot's real prompt, the developer swaps in its own system text and a student's question and runs the script again.